A technical lead at a real estate firm is about to demonstrate a custom Mac video app to agents who will use it for remote property tours. He has only a few minutes left, a test call misbehaved earlier, and he wants a quick list of things to check.

The `zoom-video-sdk-macos` skill includes a file for this purpose. The skill belongs to the partner-built Zoom plugin for Claude in Anthropic's `knowledge-work-plugins` GitHub repository and covers the Zoom Video SDK for macOS native desktop apps. Under its "Operations" heading it links to `RUNBOOK.md`, described as a "5-minute preflight and debugging checklist."

That description covers both of his needs: preflight checks, meaning checks made before going ahead, and debugging. He finds `RUNBOOK.md` beside the skill's `SKILL.md` in `partner-built/zoom-plugin/skills/video-sdk/macos/`. It is listed separately from the skill's nine-file "Start Here" reading order.